**Q: My MCP tool returns a file to Claude, and I also put the link in the result text for convenience. Now an error shows up where my tool's result should be. Related?**

It could be. When an error replaces a tool's result in a Claude file transfer, there are three things to look for: a copy of the download URL outside its target, a header name listed twice, or a response over its size limit. The target is the part of the response that carries the file's URL, so a link repeated in the text matches the first cause. Remove that copy.

A response that returns a file must stay under 1,000,000 bytes, with room to spare. The bytes stored at the target don't count toward that limit.